**Computer use in Claude Cowork**

Computer use lets Claude click, type, and navigate the user's screen directly. It needs the Claude Desktop app open on that computer, even when the Claude Cowork session runs in the cloud. The feature is available on Pro, Max, and Ultra plans. On Team and Enterprise plans it is in beta and rolling out to organizations gradually; it doesn't work in tasks started with the "Cowork" option, and it works in the new Claude experience, which combines chat and Cowork, once an owner turns it on.